So that trainees can put Claude Code and Claude Cowork lessons into practice right away instead of only watching a demo, Blank Metal runs its sessions through a tool that most participants keep open next to their terminal, according to Chief Revenue Officer Elli Rader. A presenter drives one shared session, while each participant chooses between following live and moving through the material at their own pace. This internally built, real-time training companion is called Lectern.